# True or false: five claims about an EFS bucket on Amazon S3

Each claim concerns the bucket that Anthropic's CloudFormation template creates for Enterprise Frontier Safeguards (EFS) in a customer's AWS account.

**"The bucket needs hardening after it is created."** False. It arrives with versioning on, `BucketOwnerEnforced` ownership, every form of public access blocked, and default `aws:kms` encryption under a symmetric key with rotation enabled. Lifecycle rules are included: 3 days for noncurrent versions under `slab/`, `media/` and their `safeguards-data/` counterparts, 7 days before incomplete multipart uploads abort, and 14 days for the daily Parquet inventory reports.

**"Adding one more expiry rule is harmless."** False. An added expiry rule, or a missing required rule, fails "Test setup" in the Claude Console or a later check. The bucket configuration, bucket policy, key policy, roles and role policies are not to be edited after deployment. Setting `ReviewExpiryDays`, the lifetime of review files, is the only exception.

**"The checks write to the bucket."** True. Besides reading the configuration and trying the roles, with some tries intended to be refused, they write, read and delete a small object under `verify/` or `safeguards-data/verify/`. The transcripts check writes and deletes one under `transcripts/test-setup/`.

**"A transcript is gone exactly 28 days after it was written."** False. At the default `TranscriptsExpiryDays` of 28 (range 1 to 28, changed only if Anthropic gives another number), it turns into a noncurrent version that expires 3 days on. S3 rounds each step up to the next midnight UTC and removes in the background, so removal can lag. Review summaries use the same number, or `ReviewExpiryDays` when that is shorter.

**"Deleting the stack erases the data."** False. Deleting it ends Anthropic's access, and "Stop using your bucket" in the documentation should be read beforehand. The bucket, policy, lifecycle rules and key survive, and retained data stays until the customer deletes it.